Two requests with the same bytes go to the Claude API, and the later one shows 0 in `cache_read_input_tokens`, the meter that counts input tokens read from the prompt cache. That outcome counts as a failed prompt-caching test, and the test script reports it by terminating with a non-zero exit code. The script that performs this check is the cache probe, a piece of scratch code written for the project's own stack. Its two requests are billed, and it may execute the project's tools.